**Finding out which change removed it**

A theater's lighting assistant swaps tools in and out as rehearsals move from scene to scene, while slow cue renders report back late. One evening the Claude Messages API returns a 400 containing `must leave the wait tool available after its last message`, although the wait tool is listed in `tools`.

With async tools, the wait tool can be lost through a mid-conversation tool change. The developer should scan `messages` for two culprits, since each has its own fix:

- A `tool_removal` block that withdrew the wait tool. Add it back with a `tool_addition` block that references `wait`.
- A `tool_addition` block that defined a custom tool named `wait`, replacing the real one. Rename that tool everywhere it is defined or called, or remove the block if Claude never called it.

When both are present, both need undoing: fix the name clash and add the wait tool back.